Turning a plugin on through managed settings affects every user who receives them: Claude Code installs it, keeps it on, and runs its hooks even if `allowManagedHooksOnly` is `true`, so the plugin deserves a review beforehand. Administrators take this step so that Claude can read the plugin's files in local Claude Desktop Code sessions. Open whichever managed-settings file, profile, or `HKLM` registry policy sets `disableSideloadFlags`, take the marketplace name from the `name` field of `marketplace.json`, and set `plugin-name@marketplace-name` to `true` under `enabledPlugins`.